The self-hosted Agent Proxy is a proxy you run in your network that adds saved credentials to the requests of Claude Code cloud sessions. It's in public beta and needs Claude Tag. A runner pointed at it registers and polls through it by default, and Claude Code on that runner sends each session's requests to it, including requests to `api.anthropic.com`. Apply the runner egress rule to each runner anyway, since nothing else stops a session from reaching other hosts directly. Self-hosted environments are an off-by-default public beta on Team and Enterprise plans.